Founders who want a codebase scanned for vulnerabilities, with targeted patches proposed for a person to review, are pointed to a specific tool by Anthropic's Founder's Playbook. The guide claims that it brings up problems traditional methods often overlook. One caution comes with the recommendation: the tool was in limited beta when the Playbook came out, and its availability should be confirmed before a workflow depends on it. The tool is Claude Code Security.